A Claude model and effort setting skipped early in an eval-driven cost search, because it was projected to cost more than the passing incumbent, can come back later. One measured case saw a verdict flip to cheaper than the incumbent after the estimate was redone with a token profile matched to the candidate's effort. Skipped settings are therefore kept on hold and readmitted when projections are recalibrated, which is why pruning in this walk counts as deferral and not deletion.